A morning news-digest service estimates what each step of its agent costs by counting characters and dividing by four. That guess cannot show how much of the input came from the prompt cache.

Claude Managed Agents reports real token counts per model request. The `span.model_request_end` event has a `model_usage` field meant for cost tracking and efficiency analysis:

```json
{
  "cache_creation_input_tokens": 0,
  "cache_read_input_tokens": 6656,
  "input_tokens": 3571,
  "output_tokens": 727
}
```

The service can pick these events out of the session stream (`GET /v1/sessions/{id}/events/stream`) or the events list (`GET /v1/sessions/{id}/events`) and store the four numbers for every request. In this example, 6656 tokens were read from cache and none were written to it. When converting counts to money, note that the price of a cache read differs by model, so no single rate fits all of them.